A contributor with a free week asks which experiment would do the most to strengthen the openshell-policy reference in anthropics/claude-quickstarts.

Its architecture document names NVIDIA OpenShell's gateway interceptors as the next thing to prototype. They are present in OpenShell 0.1.2 but have not been tried in the reference.

The reason is a gap in how changes reach a sandbox. Today a person's `openshell rule approve` or `openshell policy update` takes effect at once with no proof, and `verify-sandbox` checks the result only at the session's next work item. An interceptor would give the ceiling check (the proof that a policy stays within the signed limit on network access) a gateway-side home. That would bind every write to a sandbox's policy, those two commands included. The document says this "closes the largest gap in this design".